A rubric, in Claude Managed Agents (beta) outcomes, is a Markdown document of explicit criteria, each of which can be graded independently. It is the required standard that the grader scores the agent's work against. The `rubric` field of a `user.define_outcome` event accepts it in two shapes, shown as Python dict entries:

```python
"rubric": {"type": "text", "content": RUBRIC_MD}
```

```python
"rubric": {"type": "file", "file_id": rubric.id}
```

The text shape carries the Markdown inline in `content`. The file shape points to an uploaded file through `file_id`.